There is no separate field vocabulary to learn when you declare a Claude API environment, agent, or deployment in a repository. Whatever body that kind's create endpoint takes is what you save, in YAML, JSON, or Markdown, and `ant apply` (`ant` CLI 1.30.0 or later) creates the resource from it. The format choice does not extend to one kind, which is uploaded as a single bundle from a directory such as `skills/pr-summary/`. That kind is the skill, and its directory has a `SKILL.md` file at the root.